**Newest first or oldest first in a session list**

The most recently created Managed Agents sessions come first when you call the Claude API's beta List Sessions endpoint, `GET /v1/sessions`, without choosing a direction. Sorting uses each session's `created_at` time. To start from the oldest session instead, request ascending order with the value `asc`. The query parameter that holds this choice is `order`, and its only other value is the default, `desc`.

```
GET /v1/sessions?order=asc
```